Preventing users from reading each other's uploads is the application's job when those uploads share a Claude Platform workspace, because the platform doesn't scope files to end users. The safe pattern keeps a user-to-file mapping in the application's own storage, so that the backend decides which file a request may reference. Letting a browser, a mobile client or any other untrusted source name the file breaks this protection. The value to guard is the Files API `file_id`, which stays a server-side reference.